Claude seeming to have lost the early part of a conversation, or receiving old messages again, can trace back to a bad history swap that produced no error. The first symptom follows when a later request lacks the summary block; the second when summarized messages were left after it. On Claude models with preserved thinking, leftovers invalidate thinking in and after those messages, while a missing block invalidates thinking from the swap onward and also earlier thinking, unless the whole history is sent again. Both mistakes involve the `compaction` block of on-demand compaction, a Claude API beta under `compact-2026-09-04`.